**Decision guide: picking a Code with Claude workshop by session format**

The GitHub repository anthropics/cwc-workshops holds materials from workshops that Anthropic ran under the name Code with Claude. Before choosing, note the terms: the materials carry the Apache License 2.0, they are not maintained, and contributions are not accepted.

**If the group wants a contest**, choose *Agent Battle* (`agent-battle/`). Over 45 minutes, competitors configure a Claude Managed Agent by setting its system prompt, skills, MCP (Model Context Protocol) servers and model. The agent drives a local game bot over MCP. Whoever has the most diamonds wins, and ties go to the fewest tokens.

**If the group has 45 minutes and cares about memory**, choose *Agents That Remember* (`agents-that-remember/`). Its Managed Agent forgets across sessions at first. A memory store then adds cross-session persistence, and the Dreaming Service follows to consolidate past transcripts. The stated arc is "goldfish to colleague".

**If everyone must share one API key**, choose *Ship Your First Managed Agent* (`ship-your-first-managed-agent/`), which is built to run with a whole room on a single key. It centers on a Streamlit on-call dashboard with three pages open and an offline SRE Agent panel. Participants make the judgment calls as Claude Code fills in `agent.py` part by part.

**If attendees want small programs to follow on a laptop**, choose *Building Blocks* (`building-blocks/`). Its six short Python programs use the plain Messages API, and each has one line to change and rerun. They cover code execution with the Files API, programmatic tool calling, tool search, the advisor tool, effort, and the memory tool with context editing.